**Quick trick: if we flip a Claude project tag key to free text, does that bring its archived values back into play?**

It doesn't. When an owner switches a project tag key from **Predefined values only** to **Any value**, the key keeps its list of values, and anything archived on that list stays refused. This is easy to miss because the Admin API, where project tags are in beta, doesn't return the list for a key that was switched, so you can't see the blocked values there.

Restoring an archived value on a key's list is a task for an organization owner on the claude.ai tags page, https://claude.ai/admin-settings/tags.